During a review, a tech lead at a remote-workshop company is reading the code that tracks who is in a video room and whose camera is showing. She wants to know how the iPhone app should behave when someone reconnects or switches devices mid-session.

The Zoom plugin's Video SDK iOS 5-Minute Preflight Runbook, in Anthropic's knowledge-work-plugins repository, has a step on event and state handling for a Zoom Video SDK iOS app. It advises three things. Participant state should be keyed by user/session IDs. Subscribe and unsubscribe transitions should be reconciled for video, audio and share streams. Reconnect and device-change events should be treated as first-class state transitions.

The lead can turn these into review questions: what keys the participant records, whether all three stream types are reconciled, and whether reconnects and device changes have their own state handling.